**Q: If a feature's docs say it's enabled by default, that's enough for the Claude Security plugin to call its code reachable, right?**

No. In the Claude Security plugin for Claude Code, Stage 1 (Default Attack Surface Reduction) of the attack-surface-analysis skill tells Claude never to assert reachability from file names, docs or configuration intent. For each candidate, meaning code that looks reachable in the default configuration but is unused by default functionality, Claude is to trace the actual code path from the entry point to that code and record it. Ordering claims get the same treatment. Before saying that input is parsed before the code checks whether that input type is enabled (parse-before-check), Claude has to confirm that order in the code itself.